A builder who wants to restrict a Claude skill's tool access adds the allowed-tools field to the YAML frontmatter. Declaring an open-source license such as MIT is done with license. Custom details like author, version, mcp-server, category, tags, documentation and support go under metadata. None of the three is required; Anthropic's skills guide lists them as the optional frontmatter fields.

```yaml
license: MIT
allowed-tools: "Bash(python:*) Bash(npm:*) WebFetch"
metadata:
  author: Company Name
  version: 1.0.0
```